Clicking, typing, editing, running a macro and starting a data refresh are the actions to hold off on while Claude for M365 is working in your Office app, because letting each step finish reduces slowdowns. Two situations have specific answers. For a data refresh already in progress, wait for it, or end it by pressing Esc or using Stop Refresh. For an Office prompt asking whether the add-in should keep running, continue.